**Q: My typos aren't getting underlined in Claude Desktop on 3P on my Linux laptop. IT recently changed some settings. Could that be related?**

It could. Ask your IT team whether the managed-configuration key `disableNonessentialServices` is set to `true`. With that value, Claude Desktop on third-party (3P) doesn't download spellcheck dictionaries on Linux, and when a language has no dictionary, misspelled words in that language aren't underlined.

Windows colleagues can see the same effect on version 20.24353.0 or later. There the key stops the app from downloading dictionaries for the languages that Windows can't check itself. The key's default is `false`.